**Q: Experienced Terraform user here. When I read a role with `anthropic_beta_rbac_role`, can I just test whether it's built-in and treat everything else as custom?**

Don't write the logic that way. In the Anthropic Terraform provider, the `source` attribute of the `anthropic_beta_rbac_role` data source tells you whether an RBAC (role-based access control) Role is built-in or custom, and it does so through two nested read-only attributes, `built_in` and `custom`. The provider's documentation for `source` warns: "More values of `type` may be added, so do not treat every role that is not `built_in` as `custom`."

A two-way branch would mislabel a role if a new value appeared. Check for `custom` explicitly when you need to know that a role is custom, and give your logic a separate path for a role that is neither.